# How to keep track of background sessions in Claude Code

Agent view, opened with `claude agents`, lists Claude Code sessions. These steps rely on behavior that arrived in versions 2.1.203 through 2.1.206 in July 2026.

1. **Read the row first.** Version 2.1.205 (July 8, 2026) replaced raw tool call text in each row with a colored state word and a headline written by a classifier.

2. **Follow the pull request link.** That release also made agent view link the PR when a session edited, merged, commented on or pushed to an existing pull request.

3. **Leave detail views with Esc.** In 2.1.203 (July 7, 2026), the left arrow stopped closing the background tasks, diff and workflow detail views. Esc closes them.

4. **Sign in again when warned.** Version 2.1.203 added a warning for a login that is about to expire, so you can re-authenticate before background sessions are interrupted. It also put a grey ⏸ badge in the footer while manual permission mode is active.

5. **Clear finished work deliberately.** In 2.1.206 (July 9, 2026), Ctrl+X in the agents view was changed to remove a completed session permanently.

6. **Skip attaching just to upgrade.** With 2.1.206, background agents began upgrading in the background right after a Claude Code update. Earlier versions performed a slow stale-session upgrade at the moment you attached.

7. **In VS Code, check Settings for Remote Control.** Version 2.1.203 added a toggle there named "Enable Remote Control for all sessions".